**Better and more consistent outcomes for a team using Claude**

More consistent, higher-quality results across a team are what Anthropic says users gain by spelling out their preferences to Claude: their preferred way of doing the work, the tools and data to draw on, the handling of critical workflows, and the slash commands the team should have. The mechanism for passing on those instructions in Cowork, where Claude turns a user's goal into finished work, is the plugin, a package of skills, connectors, slash commands, and sub-agents.